Self-hosted Claude Managed Agents is distributed as a download that you must request, and the request goes to your Anthropic account team. Members of a Claude Console organization that already has access take a different path: they sign in to the Claude Console at https://platform.claude.com and switch to that organization. The software lets you host the Managed Agents service and its sandboxes on your own infrastructure.